Six months after a computational chemist obtained a result by having an assistant call a solver through the Model Context Protocol (MCP), a reviewer asks him to rerun it. He cannot tell which solver version ran or exactly which settings were used, and he has since begun copying these details into a spreadsheet after every call.

The MCP Scientific Computing Interest Group treats this as in scope under reproducibility and provenance, meaning the record of what went into a result. The topic is capturing the parameters, the software and solver versions, and the other inputs needed to reproduce computational results obtained through MCP. Because the group gathers practitioners' use cases to find gaps in the protocol, he can describe what his spreadsheet tracks in the #scientific-computing-ig channel on the MCP Contributors Discord, which is open to anyone.